**Confirming that the old SSO connection is gone in Claude or Console**

Before configuring a new identity provider, an administrator of a Claude or Claude Console organization confirms that the previous single sign-on (SSO) connection was actually deleted. The check takes a refresh of the "Identity and access" page and a look at one button. It read "Manage SSO" while the old connection existed, and after a completed deletion it reads "Setup SSO".